A landscape-design tool lets its operators choose any of the four latest Claude models from a dropdown. The internal settings page shows "thinking level: medium" beside every option, because the requests never specify a level and the developer assumed one shared default.

That label is wrong for one model. The effort parameter steers how much a model thinks, and its default on the Claude API varies:

| Model | Default effort |
| :-- | :-- |
| Claude Fable 5.2 | `high` |
| Claude Opus 5.6 | `medium` |
| Claude Sonnet 5.6 | `medium` |
| Claude Haiku 5.5 | `medium` |

Claude Fable 5.2 alone defaults to `high`. A request runs at a different level only when it sets effort explicitly. The developer can either display each model's own default or set effort on every request so that the label and the behavior agree.